Role names beginning with `anthropic-efs-` are refused by the bucket policy in Enterprise Frontier Safeguards (EFS, in beta) customer-owned storage on Amazon S3, with the roles of that particular setup as the only exception. For that reason, leave the string out of both the names and the paths of IAM roles you make for yourself. The rule extends to the role that deploys the setup file, the CloudFormation or Terraform file that creates the bucket.